**I've run AppSec programs for years, and scanners never know the quirks our developers carry in their heads. Was Semgrep doing anything about that?**

When Anthropic published its case study on Semgrep, the company was developing what it called organizational memory features, intended to enhance contextual security. Staff Engineer Bence Nagy explained them this way: "We're building systems that learn from developer comments and decisions to understand non-obvious facts about a codebase." The inputs are the remarks developers leave and the choices they make. Capturing that institutional knowledge is meant to make Semgrep's security assessments more intelligent over time. The case study described this work as in development.